Why can Marco reach one of Hana's two uploads but not the other on their self-hosted Claude Managed Agents server? The first is among the files of a session that Marco can read, and the second isn't part of any such session. In the preview Files API, someone else's upload is reachable only through a readable session when the person has a limited role. Marco isn't an administrator, and this limit is the one placed on the `developer` and `user` roles.